Security posture activities and the endpoint's `attested_by` field in the Compliance API expose personal data about the people who attest to controls. Activity Feed activities carry a user ID, an email address, an IP address and a user agent, and `attested_by` carries a user ID where the endpoint returns it. Copies that you collect last beyond the person's membership in the organization. Anthropic's guidance is to tell the people who attest before collecting this data.